**Q: Which languages does Ample Computer handle? And am I stuck if mine isn't one of them?**

Ample Computer, the website and app hosting plugin in the Claude marketplace, sets up apps on its own in nine languages or runtimes: Node.js, Python, Go, Ruby, PHP, Java, .NET, Elixir and Rust. Static websites get the same automatic setup. A language outside that list is still usable, according to the plugin's listing, but the route is different. In that case Claude can create a server, install whatever the app needs and run the app on that server, instead of relying on Ample Computer to set it up by itself.